`batch_process_pdfs(input_dir, operation='merge')` is the batch-processing function in the pdf skill's REFERENCE.md, in Anthropic's anthropics/skills repository. It gathers the PDFs in a directory with `glob.glob(os.path.join(input_dir, "*.pdf"))` and handles each file inside its own `try/except` block. Success is recorded with `logger.info`. A failure is recorded with `logger.error`, followed by `continue`, so a single bad PDF does not halt the rest of the batch. The merge branch appears below.

```python
def batch_process_pdfs(input_dir, operation='merge'):
    pdf_files = glob.glob(os.path.join(input_dir, "*.pdf"))

    if operation == 'merge':
        writer = PdfWriter()
        for pdf_file in pdf_files:
            try:
                reader = PdfReader(pdf_file)
                for page in reader.pages:
                    writer.add_page(page)
                logger.info(f"Processed: {pdf_file}")
            except Exception as e:
                logger.error(f"Failed to process {pdf_file}: {e}")
                continue
```